A sign-in redirect that exposes nothing except your client ID and one short-lived reference is possible with Sign in with Claude, currently a beta service. Your back end delivers the remaining values, among them `redirect_uri`, `scope`, `state`, `nonce` and the code challenge, directly to `auth.claude.com`. The reply holds the reference, `request_uri`, which goes to the browser in their place. This technique is the pushed authorization request, or PAR. One exception: a confidential client whose sign-in starts inside a waiting app puts the values in the URL, because that app doesn't hold the client assertion.